"Feed Through Claude" is step 3 of the prompt evaluation workflow. Each question in the eval dataset, the set of sample test inputs, is merged with the prompt template to form a complete prompt, and every complete prompt is then sent to Claude to get a response. With a template that begins "Please answer the user's question:", the dataset question "What's 2+2?" becomes:

```
Please answer the user's question:
What's 2+2?
```